Among the applications for a shift lead at Andre's car wash are two unusual ones. One comes from the cousin of his longest-serving employee, who sent her his way. The other comes from a man who also tried for a job there last spring.

The hiring-screener skill in Anthropic's Small Business plugin treats both as special cases. For an internal or referred candidate, it tells Claude to ask the owner before drafting anything, because the owner may want to make that call personally. So Andre should get a question about the cousin before any message to her is written.

For a candidate who applied before, the skill tells Claude to note the fact. Someone applying a second time is showing real interest, the skill says, and the owner will want to know.